**How to build a minimum viable eval**

These six steps come from Claude Academy's Introduction to Evals course, which tests an extraction prompt for Meridian, a fictional engineering consultancy. The prompt pulls `project_id`, `schedule_status`, and `top_risk` from monthly project reports.

1. **Choose a grader for each field.** The options are code, an LLM judge (a second model that decides whether an answer is right), and a person. Take the quickest one that is also reliable and scales. Code gets every field it can check exactly: `project_id`, and `schedule_status`, which is limited to `on_track`, `at_risk`, or `delayed`. The judge gets the remainder, here the `top_risk` sentence, which has many valid wordings.
2. **Design the set of cases.** A case is an input plus its expected answer. Hundreds aren't needed, since 20 to 50 simple cases are a great start. Meridian uses 50: 30 typical reports, 10 multi-project reports, and 10 with no risk section.
3. **Write down the expected answers.** Meridian stores them in a single file, `golden.json`. Each case has one record with its id, its category (`typical`, `multi_project`, or `missing_risk`), and the expected answer for each field.
4. **Set up the LLM judge** for `top_risk`, with a rubric that states what counts as correct.
5. **Run the models and grade their answers.**
6. **Hand-grade a sample** before you trust the judge.

The course's demo was recorded in August 2026 and ran on Claude Haiku 4.5, Claude Sonnet 5, and Claude Opus 5. Results will differ on newer models.